The Claude desktop app is always accessible from the user's dock. It includes quick entry, a feature that gives instant access to Claude from anywhere in the system. The app also comes with desktop extensions, which connect Claude with the user's local tools and files. Anthropic presents these as benefits of the desktop app.